**Troubleshooting: a Claude Code mod's hook was skipped**

*Symptom.* A hook that your Claude Code mod registered with `on` seems to have done nothing, the session carried on normally, and you find a line like this one:

```text
my-mod: tool.call hook skipped: threw Error: boom
```

*What the line says.* It gives the mod's name, the event, and the reason for the failure, all on one line. The place where it shows up depends on the session.

*Cause.* The hook failed. A hook fails by throwing, by timing out, or by returning a result of the wrong shape. A `ui.render` hook falls under the last case when the tree it returns doesn't validate.

*What Claude Code did about it.* A failing hook doesn't break the session. For a hook that has no `.catch` handler, the outcome turns on `next`, the function that passes the event to the next handler:

| Moment of failure | Outcome |
| :- | :- |
| Before the hook called `next` | The hook is skipped, and the next handler runs in its place |
| After `next` resolved | That result stands, and nothing is run a second time |

*If you already attached `.catch`.* A `.catch` error handler answers in place of the failed hook, but it has its own time limit, which is shorter. When the handler throws or times out, Claude Code skips the hook just as it would skip one with no handler. For a `tool.call` guard that hadn't yet called `next`, the command then proceeds as it would without the mod. Check the handler for code that can throw or for slow work.